**Q: Saving my agent gives a 400 on our self-hosted Claude Managed Agents server. It uses web search. Is the agent definition malformed?**

Not necessarily. A self-hosted Claude Managed Agents server has its own `web_tools` settings, and an agent that uses web tools has to fit them. While the two disagree, you get a `400` error both when you save the agent and when you start a session with it.

Read the last part of the error message, because that is where the server states the cause. You can resolve the mismatch from either side: edit the agent so that it matches the server's `web_tools` settings, or change those settings so that they permit what the agent asks for.